**Q: Smallest Go snippet that sends one prompt to Claude Opus 5.6?**

With the Anthropic Go SDK, call `client.Messages.New` with a context and an `anthropic.MessageNewParams` that sets `MaxTokens`, `Messages` and `Model`:

```go
client := anthropic.NewClient()

message, err := client.Messages.New(context.TODO(), anthropic.MessageNewParams{
	MaxTokens: 1024,
	Messages: []anthropic.MessageParam{
		anthropic.NewUserMessage(anthropic.NewTextBlock("What is a quaternion?")),
	},
	Model: anthropic.ModelClaudeOpus5_6,
})
if err != nil {
	panic(err.Error())
}
```

The prompt is built in two layers: `anthropic.NewTextBlock` wraps the string, and `anthropic.NewUserMessage` wraps the block in a user message. Check `err` before you use `message`. Remember `MaxTokens` too: the SDK doesn't verify required fields and sends an unset `MaxTokens` as `0`, which the API can accept while returning no output.